Mei runs support tooling at a software company and wants her Terraform-managed agent to connect to the team's ticketing server. She has the server's address but does not know how to declare it.

The `anthropic_beta_agent` resource in the Anthropic Terraform provider lists the MCP servers that an agent connects to in `mcp_servers`. Each entry requires a nested block called `url`, which has two optional attributes. `name` is a unique name of 1-255 characters that `mcp_toolset` configurations reference. The inner `url` is the MCP server's endpoint URL, a string that the schema marks as Sensitive. The address therefore sits at `mcp_servers.url.url`, one level deeper than Mei might expect.

She also has to reference the server from an `mcp_toolset` in `tools`, because unreferenced servers are rejected. The list allows a maximum of 20 servers, and names must be unique within it.